**Q: I'm filling in Path prefixes for our Google Cloud connection in Claude Tag. Is `/storage/` good enough? It seems like the simplest way to cover everything in Cloud Storage.**

It covers too much. A Google service's Model Context Protocol (MCP) endpoint can share a host with its REST API, and a short prefix such as `/storage/` can cover an MCP endpoint too. In the connection's **Edit connection** dialog, include the API version in each prefix, as in `/storage/v1/` or `/bigquery/v2/`. Uploads and downloads have their own paths, so add the ones Claude needs:

```
/upload/storage/v1/
/download/storage/v1/
/resumable/upload/bigquery/v2/
```

One side effect applies to `storage.googleapis.com`: with path prefixes set, the JSON API can't find objects with a slash in their name, so those objects need the bucket's XML API path as well.